# Code review: an `sshHostCommands` entry for Claude Desktop

The change below adds an SSH connection to Claude Desktop's environment selector. With `sshHostCommands`, Desktop finds the host by running the entry's command locally, each time a connection or an additional machine for it is created, and connecting to the host in the command's output. `acme-dev` stands for the team's own tool.

```json
{
  "sshHostCommands": [
    {
      "id": "_devbox",
      "name": "Dev box",
      "command": "acme-dev create | tail -1",
      "sshIdentityFile": "~/.ssh/id_ed25519",
      "startDirectory": "projects"
    }
  ]
}
```

**`id`: change needed.** The first character must be a letter or digit. After that, ASCII letters, digits, `.`, `_`, and `-` are allowed, up to 64 in total. Pick a value that no other entry in `sshHostCommands` or `sshConfigs` uses, and settle it now. The host is kept under the `id`, so renaming it later leaves the connection with no host, although its machines keep running and remain reachable from Desktop.

**`command`: change needed.** The pipe won't work, and neither would a variable, because Desktop doesn't treat this field as shell syntax. Give only a program and its arguments.

**`startDirectory`: change needed.** This optional default folder on the remote machine has to be `~` or start with `/` or `~/`.

**`name`: approved.** It is required, along with `id` and `command`, and it fits the limit of 200 characters on one line.

**`sshIdentityFile`: approved.** It names the private key. Dropping it is also valid and makes the connection use the SSH configuration or SSH agent.

Revised version:

```json
{
  "sshHostCommands": [
    {
      "id": "devbox",
      "name": "Dev box",
      "command": "acme-dev create",
      "sshIdentityFile": "~/.ssh/id_ed25519",
      "startDirectory": "~/projects"
    }
  ]
}
```

Reviewers should test on Desktop v3.6556.0 or later (macOS, Linux) or v4.16336.0 or later (Windows, where the command needs the program's full path and Desktop must connect through the OpenSSH client).